A custom UI should wait until joining and starting meetings is stable in an iOS app built on the Zoom Meeting SDK; until then, the default/full UI is the one to use. The wording behind this is "Choose default/full UI first, then move to custom UI after stable join/start", and it comes from the Meeting SDK iOS 5-Minute Preflight Runbook in the partner-built Zoom plugin for Claude.